Each time a school-timetable software team starts a Claude Managed Agents session on its codebase, someone pastes in the same page of instructions about writing database fixtures and naming branches. The pasted copies have started to drift apart.

Those instructions can live in the GitHub repository as skills. Beginning August 7, 2026, a Claude Managed Agents session that mounted a repository discovered any skills in that repository's root `.claude/skills` directory automatically. The team commits its skills there and mounts the repository, and the agent has them for that session.

Location and timing both matter. The directory that gets searched is `.claude/skills` at the repository root, and discovery takes place at session start.